# Confusion and dilution compared in the ip-legal trademark triage

Trademark mode in the `infringement-triage` skill (ip-legal plugin, Anthropic's claude-for-legal repository) treats confusion and dilution as distinct analyses. In both, "senior mark" means the mark of the party claiming that its right is being taken, and the output is a set of flags for an attorney.

| | Confusion | Dilution |
|---|---|---|
| Governing authority | The applicable circuit's multi-factor test: du Pont, Polaroid, Sleekcraft or other | The federal TDRA, 15 U.S.C. § 1125(c), plus any applicable state statute |
| Where citations come from | The `clearance` skill, which also has the logic for picking a test | *Starbucks Corp. v. Wolfe's Borough Coffee, Inc.*, 588 F.3d 97 (2d Cir. 2009), named as representative on fame |
| What Claude is told to do | Cite the test, walk each factor, flag what cuts each way | Check fame, separate blurring from tarnishment, consider defenses |

The confusion analysis lists eight factors: similarity of marks, similarity of goods or services, channels of trade, consumer sophistication, strength of the senior mark, intent, actual confusion, and likelihood of expansion (also called bridging the gap). Marks are compared on sight, sound, meaning and commercial impression. Goods and services need not be identical, since the skill applies an expected-source test.

Dilution has a threshold. The senior mark must be famous to the general consuming public, so a niche-famous mark is not enough, and a mark that is not plainly famous nationally leads Claude to flag the dilution theory as a stretch. Two kinds of harm are distinguished: blurring damages a mark's distinctiveness, and tarnishment damages its reputation. The listed defenses are comparative advertising, news reporting, fair use and non-commercial use.